`compact_20260112` is the edit that goes inside `context_management` to turn on server-side compaction for an agent using the Claude SDK tool runner (beta), the helper that automates tool calling. The edit is paired with the beta `compact-2026-01-12`, and both are needed. A different beta, `compact-2026-09-04`, belongs to the runner's methods for compacting at a moment you choose, so it is not the one to pair with this edit.